**Q: A colleague says editing a skill or CLAUDE.md should trigger regression tests and can hold up a merge, same as a code change. Is that really Anthropic's advice?**

A: Yes. Anthropic's AI-native SDLC playbook says the agent eval suite, a set of prompts paired with acceptance checks, should run non-interactively in CI on a schedule and on any change to CLAUDE.md, skills or hooks. Its argument is that this configuration steers the agent and deserves the regression testing that code gets. The pass-rate threshold is enforced as a merge check, so a skill change that drops the pass rate is reviewed before it merges. Runs are logged so that results can be compared over time, and approval belongs to the team that owns the configuration change.